Watching Claude Code retry through a long overload, a site reliability engineer named Yuki sees the pauses grow and then level off at about half a minute. She wants the later attempts to keep drifting further apart.

That plateau is the backoff ceiling for requests the API rejects with a `529` overloaded error. `CLAUDE_CODE_OVERLOADED_RETRY_MAX_DELAY_MS` sets it in milliseconds, and its default is 32000. It can be raised as far as 300000 so that later retries continue to spread out while the API is at capacity:

```bash
export CLAUDE_CODE_OVERLOADED_RETRY_MAX_DELAY_MS=120000
```

Versions matter here. The variable requires Claude Code v2.1.296 or later, and values above 64000, including Yuki's 120000, require v2.1.323 or later. It has no effect when `CLAUDE_CODE_RETRY_WATCHDOG` is set to `1`, or when the rejected request was sent in fast mode.